**Comparison: three ways a Cowork plugin connects to an MCP server**

The create-cowork-plugin skill in Anthropic's knowledge-work-plugins repository has a Cowork plugin declare its MCP servers in `.mcp.json`, a JSON file at the plugin root, under the key `mcpServers`. It describes three server types.

| Type | Where it runs | Fields in the skill's example |
| --- | --- | --- |
| stdio | Local process | `command`, `args`, `env` |
| SSE | Remote, server-sent events transport | `"type": "sse"`, `url` |
| HTTP | Remote, streamable HTTP transport | `"type": "http"`, `url`, `headers` |

The stdio example launches a script shipped inside the plugin:

```json
{
  "mcpServers": {
    "my-server": {
      "command": "node",
      "args": ["${CLAUDE_PLUGIN_ROOT}/servers/server.js"],
      "env": {
        "API_KEY": "${API_KEY}"
      }
    }
  }
}
```

For SSE, the skill's example is a server named `asana` at `https://mcp.asana.com/sse`. Its HTTP example points at `https://api.example.com/mcp` and sends the header `"Authorization": "Bearer ${API_TOKEN}"`.

All three types share one substitution syntax, `${VAR_NAME}`, which every MCP config supports. `${CLAUDE_PLUGIN_ROOT}` resolves to the plugin directory, and the skill says always to use it for portability. The pattern `${ANY_ENV_VAR}` draws on the user's environment variables, which is how `${API_KEY}` and `${API_TOKEN}` get their values. Each required variable should be documented in the plugin README.

A separate case covers servers listed in the MCP directory without a `url`, which happens when the endpoint is dynamic. A plugin can refer to such a server by name. When the server name in the plugin's MCP config is the same as the directory entry's name, the match counts just as a URL match would.